**Q: How do I get Claude Code self-hosted runners to let go of sessions nobody's using, and what timeout makes sense?**

Start every runner with `--release-idle-session-min` and a number of minutes, for example `--release-idle-session-min 30`. The runner then releases any session that stays idle that long, whether a person or a cloud scheduled task started it. The exception is a session held through `--hold-idle-file` for processes it left running.

Choose a value longer than the pauses people take mid-task, yet short enough that each scheduled run is released before the task's next run starts. A released session resumes without work it hadn't pushed, and some sessions never count as idle, so set `--kill-session-after-min` too. Self-hosted environments are in public beta on Team and Enterprise plans.